**Q: Renovate opens our dependency PRs, and Claude's PR Steward answers with `PR Steward didn't start: a bot opened this pull request`. How do I get it to work on them?**

On github.com, PR Steward works on another service's bot's pull requests only when the repository lists that bot. Follow these steps:

1. On the default branch, list the bot in the `steward:` block of `.claude/skills/steward/SKILL.md`.
2. Ask an Owner of your Claude organization to check that the repository's **Steward** setting is **On** or **On (including drafts)**.
3. If the repository had no `steward:` block until now, wait up to an hour.
4. Comment `@claude steward` from an account with write access.

On GitHub Enterprise Server, or when `claude[bot]` opened the pull request, fix failing checks yourself.